A Slack reply saying "Claude Tag is unavailable because Routines aren't enabled for your organization…" has two possible paths. On one, an admin finds a setting switched off and enables it, which lets any user mention `@Claude` again. On the other, that setting is already on, and the organization's account team is the next contact. The setting that decides between them sits under **Organization settings > Capabilities** and is named **Scheduled tasks**.